**Every time I open Claude Code I end up pasting in my open issues and what changed recently. Is there a way to load that automatically?**

Use a `SessionStart` hook. Hooks are handlers that Claude Code executes on its own at set points in its lifecycle, and `SessionStart` is the event that fires when a new session begins or an existing one is resumed.

Your case is what it suits: pulling in development context such as existing issues or recent changes to the codebase. It is also a good place to set up environment variables. A hook that only supplies context can simply print it, because Claude Code adds a `SessionStart` hook's plain-text stdout to Claude's context. For instructions that never change, CLAUDE.md is the better home.